**Tool definitions after an async call**

The definition of a custom tool that has had an async call must be present in each later Claude API request of that conversation. An async call is one answered first with `"status": "running"`, with output sent afterward. The requirement doesn't expire when the call ends, and a request that omits the definition returns a 400 error. Mid-conversation tool changes are the way to keep Claude from calling the tool again while its definition stays in place.